**Q: I'm building a UI on the TypeScript Agent SDK and want a model picker, a slash command menu and a context meter. Can the SDK give me that data so I don't hardcode it?**

Yes, the `Query` object returned by `query()` has introspection methods for all three:

```typescript
initializationResult(): Promise<SDKControlInitializeResponse>;
reinitialize(): Promise<SDKControlInitializeResponse>;
supportedCommands(): Promise<SlashCommand[]>;
supportedModels(): Promise<ModelInfo[]>;
supportedAgents(): Promise<AgentInfo[]>;
accountInfo(): Promise<AccountInfo>;
getContextUsage(opts?: {
  detail?: 'summary' | 'full';
}): Promise<SDKControlGetContextUsageResponse>;
```

Use `supportedModels()` for the picker, `supportedCommands()` for the menu and `getContextUsage()` for the meter, with `detail` set to `'summary'` or `'full'`. `initializationResult()` returns the full initialization result, including supported commands, models, account info and output style configuration. `reinitialize()` re-sends the `initialize` control request to the running CLI and returns a fresh result instead of the cached first-connect one.